# Troubleshooting: a memory version from Amazon Bedrock has no content

**Symptom.** A memory store call in the Claude API beta on Amazon Bedrock succeeds, but the memory version in the response has nothing useful in `content`.

**Background.** The Retrieve a Memory Version endpoint returns a `BetaManagedAgentsBedrockMemoryVersion` object. That object is one entry in a memory's history on Amazon Bedrock: it captures one change along with its author.

**Check 1: look at `redacted_at`.** A redacted version can still be retrieved, and the request does not fail. Its `content`, `path`, `content_size_bytes` and `content_sha256` are all set to `null`. The `redacted_at` field is the one that tells you whether the version was redacted.

**Check 2: look at `view`.** The optional `view` query parameter (`BetaManagedAgentsMemoryView`) governs whether `content` is included in a `memory` or `memory_version`. Retrieve operations default to `full`, whereas list, create and update operations default to `basic`. Confirm which kind of call produced the object and whether it set `view`.

**Do not infer redaction from `content` alone.** The example 200 response for the retrieve endpoint has a null `content` on a version that is not redacted. This excerpt shows the relevant fields:

```json
"content": null,
"content_sha256": "ba7936d94c84d948a2232088f78228f175df6a8353b2d5bc9228eee5794a0024",
"content_size_bytes": 28,
"path": "/preferences/formatting.md",
"redacted_at": null,
"redacted_by": null
```

Here the path, size and hash all hold values, which a redacted version would not show. The remaining fields in that response are `id`, `created_at`, `created_by`, `memory_id`, `memory_store_id`, `operation` (with the value `"created"`) and `type` (with the value `"memory_version"`).